A teaching assistant named Sofia is preparing lab machines for a workshop on keeping long agent runs within their context limit. The machines carry whatever Python and library versions were installed last term, and she needs a checklist.

The workshop follows the Claude Cookbook recipe "Automatic context compaction," published November 24, 2025, which teaches SDK-based compaction: the Anthropic Python SDK compresses conversation history through the `compaction_control` parameter. Its required tools are:

- Python 3.11 or higher
- an Anthropic API key
- Anthropic SDK version 0.74.1 or later

Any machine with Python 3.10 or an older `anthropic` package falls short and needs upgrading. Sofia should also tell attendees that the recipe assumes a basic understanding of agentic patterns and tool calling. Students working with Opus 4.6 are pointed toward server-side compaction instead.